The UserTesting plugin for Claude, which connects UserTesting to an AI workflow, shows ten tools on its Claude marketplace page. Nine of them begin with the prefix `ut___`, and the tenth is `x_amz_bedrock_agentcore_search`. The full list, in the order given, is:

```
ut___accounts
ut___audiences
ut___check_approval_status
ut___create_test
ut___launch_test
ut___test
ut___test_plan
ut___test_summary
ut___workspaces
x_amz_bedrock_agentcore_search
```